During code review at a small training-simulation studio, lead engineer Daniel finds that the menu script, the lobby script and a settings panel each talk to Zoom's video library on their own. He wants a rule he can give the team about where such calls belong.

The Zoom Plugin, a partner-built Claude plugin for planning, building and debugging Zoom integrations, has one in its Video SDK Unity design guidance: "Keep wrapper calls behind one Session Manager abstraction." The wrapper is the Zoom Video SDK Unity Wrapper, and the Session Manager is the script that stands between it and the Unity scene and UI.

The recommendation matches the plugin's architecture, where the Session Manager Script is the only component that calls the wrapper. Daniel has the team move every wrapper call into that one script, so the menu, lobby and settings panel call the Session Manager instead.